**Q: My WPF app built on the Zoom Video SDK turns each frame into a PNG in a MemoryStream before showing it. Is there a quicker way?**

Yes. The UI Integration Guide for the Zoom Video SDK on Windows, part of the partner-built Zoom plugin in the anthropics/knowledge-work-plugins repository, flags that same pattern in its WPF sample as a medium-severity issue. WPF needs a `BitmapSource`, while the frame is held as a `Bitmap`. Instead of encoding the frame as PNG through a `MemoryStream`, the guide recommends converting it with `System.Windows.Interop.Imaging.CreateBitmapSourceFromHBitmap`, which takes the handle returned by `bitmap.GetHbitmap()`. The guide presents this as the faster alternative. That handle has to be released afterwards with `DeleteObject` to prevent a GDI handle leak.